**Q: I'm new to planning projects. When the Bio-Research plugin's problem-selection skill says "parameters," what does it actually mean?**

In the Parameter Fixation Strategy, a reference file of the scientific-problem-selection skill in Anthropic's Bio-Research plugin, parameters are the choices that define a research project. Eight common ones are listed:

- **System:** which organism, cell type, tissue or molecule
- **Question:** which biological phenomenon to study
- **Tool/Method:** which experimental approach
- **Application:** what practical use or goal
- **Output:** what form the results will take
- **Collaborators:** who the scientist will work with
- **Timeline:** how fast the work must move
- **Resources:** what is available or necessary

The skill helps a scientist decide which of these choices to hold fixed and which to keep flexible.